**I just made an artifact in Claude and added the dot. plugin. How do I actually get my teammates to comment on it?**

Tell Claude "add dot. feedback to my artifact". The listing for dot., a feedback plugin in the Claude marketplace, says that Claude responds to that request by creating a shareable review link. Send the link to your teammates. Anyone who has it can click anywhere on the page and leave a pinned comment, meaning a note attached to the spot they clicked. A teammate with a remark about a heading, for example, can click on that heading and write the comment there. Afterwards you can ask Claude to check your feedback from within the conversation.